**Is `tool_addition` a top-level request parameter next to `tools`, and can I send it after any turn?**

Neither. In Claude's mid-conversation tool changes (Messages API beta, header `inline-tools-2026-09-15` or `mid-conversation-tool-changes-2026-07-01`, on models such as `claude-opus-5-6`), `tool_addition` and `tool_removal` are content blocks. They go in the `content` array of a `role: "system"` message, alone or with `text` blocks:

```json
{
  "role": "system",
  "content": [
    {"type": "text", "text": "Weather lookups are now available."},
    {"type": "tool_addition", "tool": {"type": "tool_reference", "name": "get_weather"}}
  ]
}
```

The change takes effect from that point in the conversation onward. Position is restricted: the message must meet the usual placement rules for mid-conversation system messages, and it can't directly follow a paused turn.